Halfway through a refactor with Claude Code on her desktop computer, Ingrid has to leave for her son's football practice. The work depends on files on that machine and needs her input now and then, so she would normally let it sit until evening.

Claude Code Remote Control lets her keep steering. Claude goes on running on her own machine, in the CLI, Desktop, or VS Code, while she starts or drives the session from claude.ai/code or the Claude mobile app. Setup means running one of these:

```
claude remote-control
```

```
/remote-control
```

Remote Control is best for guiding in-progress work from another device. From the sideline, Ingrid opens the Claude app on her phone and directs the session, while the actual work happens on the computer at home.